**Q: Before I start the MCP chatbot from Claude Academy, should I set up a database or a storage folder for the documents? I assumed they'd have to live somewhere on disk.**

You don't need either one for the documents. In the CLI chatbot project from the Claude Academy course "Claude with Google Cloud's Vertex AI", all documents are stored in memory, a choice made for simplicity. The collection includes files like `document.pdf`, `spreadsheet.xlsx`, `report.txt` and `spec.md`. The project's MCP (Model Context Protocol) server exposes two tools to Claude for working with these in-memory documents, one that reads a document's contents and one that updates a document's contents.